The week after Sofia's IT team handed control of Claude access levels to the company's identity provider, team leads who had been configuring Claude in their Slack channels showed as **Not in effect**. Sofia is ready to re-add all of them.

She doesn't need to. These leads are Claude Tag channel managers (Enterprise plan), whose role works only on the **Custom roles** access level. When identity provider management is turned on after managers were added, the next sync sets every member's level from the group mappings. Managers who were moved to **Custom roles** by hand show **Not in effect** until a mapped group covers them.

Each channel's role and its group are kept. Sofia puts the leads in an identity provider group and maps it to **Custom roles**.